Object counts on a craft marketplace's storage chart look too low. The developer's script reads listing reports from `inventory/` only, in an Amazon S3 bucket that the marketplace holds for Enterprise Frontier Safeguards (EFS) on Claude Platform. It is skipping two of the four S3 Inventory configurations that the EFS Terraform file creates. All four deliver reports into the same bucket, under two prefixes:

| Inventory | Lists | Report prefix |
|---|---|---|
| `anthropic-slab` | `slab/` | `inventory` |
| `anthropic-media` | `media/` | `inventory` |
| `anthropic-safeguards-slab` | `safeguards-data/slab/` | `safeguards-data/inventory` |
| `anthropic-safeguards-media` | `safeguards-data/media/` | `safeguards-data/inventory` |

Each runs `Daily` and writes `Parquet`. Because `included_object_versions = "All"`, a report covers every version of an object, so a count of entries is a count of versions. The optional fields are `Size`, `LastModifiedDate`, `ETag`, `StorageClass`, `IsMultipartUploaded` and `EncryptionStatus`.